An architecture studio's developer compares permissions against observed activity for the bucket behind a Claude-based drawing-annotation tool. One role can delete, and it has a listing permission that never seems to be used.

This is the `maintenance` role, from the Terraform setup file for an Enterprise Frontier Safeguards (EFS) customer-held Amazon S3 bucket on Claude Platform. Its policy, `anthropic-maintenance`, allows reading, writing and soft-deleting under `slab/`, `media/` and `slab-manifest/`, plus their `safeguards-data/` counterparts. Soft-deleting means `s3:DeleteObject`; the role lacks `s3:DeleteObjectVersion` and never removes a version. It can also read inventory reports and the bucket configuration, and use `kms:GenerateDataKey` and `kms:Decrypt` only through S3.

The idle permission is `s3:ListBucketMultipartUploads`. Anthropic did not make that call when the file was written; it is granted so later use needs no update. Role policies must not be edited after applying.